**Q: Coming from raw HTTP, I know the Claude API returns `stop_reason` and `output_tokens`. How do I read those in C#?**

Convert the name to PascalCase: drop the underscores and capitalize each word. Properties in the Claude API C# SDK are the PascalCase equivalent of the API's snake_case wire fields, so `stop_reason` becomes `StopReason` and `output_tokens` becomes `OutputTokens`, which sits under `Usage`:

```csharp
var response = await client.Messages.Create(new MessageCreateParams
{
    Model = "claude-opus-5-6",
    MaxTokens = 1024,
    Messages = [ new UserMessageParam { Content = "Name three rivers." } ],
});

Console.WriteLine(response.StopReason);
Console.WriteLine(response.Usage.OutputTokens);
```

When you know a wire field's name, write the PascalCase property and compile. Searching the DLL with `strings` for the snake_case name won't surface it.